**Mapping Claude's bounding boxes onto an uploaded PDF**

*I rescale Claude's coordinates for PNG scans already. Can I reuse the same math for PDFs that I upload directly?*

You can't. Rescaling starts from the pixel dimensions of the image you uploaded: from those you compute the size Claude resized it to, and from that size you convert coordinates back. A PDF upload doesn't give you that starting point. With the Claude API's PDF support, pages are rasterized (turned into images) server-side at dimensions you don't control, so returned coordinates can't be reliably mapped onto the page.

For coordinates on PDF content, rasterize the pages yourself, resize each image to fit your model's limits before uploading, and use the returned pixel coordinates directly against the image you sent.